`managed-agents-2026-04-01` is attached automatically by the SDK to every `client.beta.sessions.*` call in Claude Managed Agents. That covers `client.beta.sessions.create` as well as `client.beta.sessions.events.send`, the call that can deliver a `user.define_outcome` event. Outcomes, which are goals graded against a rubric in an iterate, grade, revise loop, need no additional header. Code that uses these SDK session calls therefore sets no beta header by hand to use outcomes.